A consultant drafting a workshop for nonprofit managers wants an example of deal-breakers: the findings that would make a team walk away from an AI model. Prosper Global, a global humanitarian organization, had two when it assessed Claude for CARM, its Community Accountability Reporting Mechanism, which receives feedback that can include safeguarding concerns. Nayid Orozco, AI Solutions and Delivery Manager, explained: "What would have disqualified a model was any ambiguity on data use, or any sign that it would confidently invent things on sensitive content." The first concerns the provider's handling of data, and the second concerns the model's output. Orozco also described the method the team used to check: "We tested by running real cases through it and checking the output, not by taking it on trust."